**We authenticate to Claude Platform on AWS with API keys. Does that rule out any of the AWS managed policies?**

No, all five cover it. API key authentication depends on `CallWithBearerToken`, a route-less IAM action, meaning that it maps to no API route. The policies get it in different ways:

- `AnthropicReadOnlyAccess`, `AnthropicInferenceAccess` and `AnthropicSelfHostedEnvironmentAccess` list it by name.
- `AnthropicLimitedAccess` has it because it includes every `AnthropicInferenceAccess` action.
- `AnthropicFullAccess` has it through `aws-external-anthropic:*`.

Custom policies are where it gets missed. The action does not bind to a workspace ARN, so a custom policy scoped to one workspace needs a separate `Allow` for `aws-external-anthropic:CallWithBearerToken` with `Resource: "*"`.